To give an Enterprise user on a custom role access to Claude's new version of projects during its public beta, check which capabilities the role includes. It needs Claude Code and Claude Code cloud sessions. It also needs Chat, Chat and Cowork unified, and Code execution and file creation. The sixth required capability carries the feature's own name: Projects (beta).